`balancesOnly` and `internalAccountIds` are the two variables that the `tres-data-collection-commit` skill of the TRES Finance plugin for Claude Code sets on the Tres Finance `triggerCommit` mutation, which starts on-chain data collection. `balancesOnly` is `true` to collect only current balances and `false` for full data collection, meaning transactions plus balances. `internalAccountIds` is `null` to cover all wallets, or an array of wallet IDs to cover specific ones.

```graphql
triggerCommit(
  balancesOnly: $balancesOnly
  internalAccountIds: $internalAccountIds
) {
  status
  message
  commitId
}
```